Thirty minutes is the time that one Code w/ Claude 2026 session allows for taking a project from zero to deployed. According to its description, the build is carried out live during the session. The session with this start-to-deployment format is called "Building with Claude on Google Cloud", and it is listed among the Code w/ Claude session pages on claude.com.